Halfway through a long support conversation, a hotel chain's booking system learns that the guest has been upgraded to a loyalty tier with different cancellation rules. The developer has been pasting such updates into the guest's own message, which mixes operator instructions with customer text.

Managed Agents sessions on Amazon Bedrock accept a system message event for this, sent through the beta Send Events endpoint, `POST /anthropic/v1/sessions/{session_id}/events`. The response returns it as a `BetaManagedAgentsBedrockSystemMessageEvent`: a mid-conversation system message whose system-role content is appended to the session as a `role: "system"` turn. The top-level system prompt is not replaced.

Several limits apply. A request may hold at most one such event, it must come last, and it must directly follow the `user.message`, `user.tool_result` or `user.custom_tool_result` it accompanies. Only models that accept mid-conversation system messages support it.